**Q: Privilege filters in claude-for-legal /demand-intake: what are they?**

They are the list of internal analysis that must not appear in the demand letter. Question 13 of the skill's strategic block asks you to identify that material and gives four examples: facts you haven't verified, your doubts about your own case, strategic reasoning, and prior settlement discussions.

The skill, part of the litigation-legal plugin in Anthropic's claude-for-legal repository, warns that a single badly worded sentence can waive privilege on related analysis, so it asks counsel to be explicit about what stays out. The answers go under the Privilege filters heading of the intake file as what cannot appear in the draft.